"And compare the two" makes sense only after the earlier requests it refers to, "Summarize the README" and "Actually also check the CONTRIBUTING guide". A chat bridge can pass all three straight into a single Claude Managed Agents (beta) session: open the event stream, send them back to back, then read. The agent takes them in the order sent and replies to the set as one coherent turn. Message queuing, the server-side ordering of user events, is what makes this work.